Capping one Claude Managed Agents session at $5 of list-price consumption means passing `"500"` as the amount, because the value is a string in cents. Once the total reaches the cap, the platform issues no new model requests and the session goes `idle` with `stop_reason: budget_reached`. The request in flight still finishes, so the cap bounds new work rather than stopping at an exact figure. This mechanism is the session budget, which can be added only when the session is created. It should not be confused with `task_budget` on the Messages API, an advisory token budget for the model's own pacing.